**Will my `claude -p` scripts use up my plan limits?**

*I've always rationed my scripted `claude -p` runs because they eat into the same limits as my normal Claude Code sessions. Still true?*

That stops being true on June 15, 2026. From that date, usage of the Claude Agent SDK and of `claude -p`, which is Claude Code's non-interactive mode, no longer counts toward your Claude plan's usage limits. The limits themselves weren't raised or lowered by this update. They are reserved for interactive work in Claude Code, Claude Cowork, and Claude. Your scripted runs are supported instead by a separate monthly Agent SDK credit, which eligible Pro, Max, Team, and Enterprise users can claim.